**Claude Design availability by plan**

Claude Design was in beta on paid plans as of June 17, 2026, according to Anthropic's changelog. Its default setting depended on the plan. On Pro, Max, Ultra and Team, the product was on by default. On Enterprise it was off by default, and it stayed off until an admin turned it on.